**Got 404 on one Claude Tag session delete and 503 on another. Are they gone?**

*Scripting deletions against the Compliance API. I was treating 404 as "already deleted."*

Don't count either response as confirmation; `200` is the one that confirms a deletion. A `404` tells you the call deleted nothing, and the session can still exist. Verify the session ID, and make sure your Compliance Access Key covers the organization the session belongs to. A `503` leaves the outcome uncertain, since the session might not be deleted. Read the `x-should-retry` header on that response, and resend the request when its value is `true`. This applies to the beta session delete endpoint, available on the Enterprise plan with the Compliance API enabled.